Developers working through Claude in Microsoft Foundry, Claude Models on Google Cloud (Anthropic managed), Claude Platform on AWS, or the Claude API have access to a public beta that makes requests smaller in long conversations and agent loops by sending only new messages each turn. Anthropic listed those four platforms in its November 2, 2026 changelog entry for the feature, which is named message threads.